**What actually drives AI transformation in a company? Is it mostly about giving people the tools?**

Access is only one part. Claude Academy's resource "Building AI-fluent organizations" identifies three levers that drive organizational transformation with AI:

1. **Mindsets:** the mindsets people hold.
2. **Skills:** the AI-related skills people can use on complex tasks.
3. **Access:** the access people have.

Handing out tools addresses the third lever and leaves mindsets and skills unaccounted for. The skills lever is also specific: it concerns AI-related skills that people can apply to complex tasks. You can find "Building AI-fluent organizations" in the Claude Academy collection "Building effective human-agent teams."